**Q: Our team has services in both Python and TypeScript. I assumed the S3 and Redis session store examples only exist for the Python Claude Agent SDK. Is that right?**

No, both have TypeScript counterparts. A `SessionStore` is the pluggable backend that the Claude Agent SDK mirrors transcripts to. The Python S3 reference adapter mirrors the one in the TypeScript SDK repository (`anthropics/claude-agent-sdk-typescript`) under `examples/session-stores/s3/`, and the Python Redis adapter mirrors the TypeScript SDK's `RedisSessionStore` reference implementation.

The Python adapters are reference code that you copy into your project, and they are neither packaged nor maintained as production code. Postgres needs more care across languages: the Python and TypeScript Postgres reference adapters use different schemas, so they can't share one table until you align them.